A call-center summarizer's requests are not getting prioritized handling, and the developer cannot tell why. Perhaps traffic exceeded the company's allowance, or perhaps the calls never qualified. The company holds an existing Claude API Priority Tier commitment, a legacy arrangement no longer sold.

The response headers help separate the cases. Headers beginning `anthropic-priority-`, such as `anthropic-priority-input-tokens-remaining`, come back when a request uses `service_tier="auto"` with a model that has a Priority Tier commitment. Their presence shows that the request was eligible for Priority Tier, even if it was over the limit. Eligibility is distinct from assignment, which appears in the response's `usage.service_tier` field. If the headers are present but that field is not `"priority"`, the call qualified yet was not assigned. If they are missing, the developer should check the model and the `service_tier` value.